**Q: Who could use Claude web search on launch day?**

Paid Claude users in the United States. When Anthropic launched web search on March 20, 2025, it offered the feature in feature preview to all paid users in that country. Users on the free plan and users in other countries did not have it yet; Anthropic said at the time that support for the free plan and for more countries was coming soon. That expansion was confirmed in an update dated May 27, 2025, which stated that web search was available globally on all Claude plans.